**`--capacity 1` and `--drain-grace-sec 0` on a Claude Code self-hosted runner**

These two runner settings limit a container to exactly one session in Claude Code self-hosted environments (public beta, Team and Enterprise plans):

```
--capacity 1 --drain-grace-sec 0
```

The value `0` is already the default for `--drain-grace-sec`. Use them with a fresh container or VM for every runner process, destroyed when that process exits. Raising the capacity, or setting a positive drain grace, lets one container serve multiple sessions from the same locked owner.